Client accounts, holdings and transactions are out of reach for the Claude marketplace plugin that covers Franklin Templeton funds, and trade execution is not among its functions either. What it provides is informational content, which its listing says "is not personalized investment advice." These limits apply to Franklin Templeton Funds and Insights, a connector that works through two read-only tools.